**I'm writing the list of allowed hosts for our self-hosted Claude Managed Agents server. The agents use OAuth credentials. Is there anything easy to forget?**

Include the host of the OAuth token endpoint. A self-hosted Claude Managed Agents server can refresh an OAuth token only if the token endpoint's host is allowed. Leave it out and the agent loses access when its token expires.

This omission is easy to miss in a quick test, because the loss of access comes at expiry and not when the session starts. For each OAuth credential that your agents use, find the token endpoint and confirm that its host is allowed on the server before you move the application over.